**What an attestation's value tells you, and what it leaves open**

Organizations use the Security posture page to record attestations for their security controls. Changes reach the Compliance API's Activity Feed as `org_security_control_attestation_updated` activities, which a security information and event management (SIEM) system can ingest. The `status` field holds the value, under names that differ from the labels people see:

| Label | `status` |
| --- | --- |
| Completed | `completed` |
| Accepted risk | `accepted_risk` |
| Attested as Failed | `control_failed` |
| Reviewed (information-only control) | `completed` |

Two labels share one value. Since the feed does not mark a control as automatic, manual or information-only, `completed` by itself cannot tell Reviewed from Completed.

Consider this excerpt from Anthropic's sample activity:

```json
{
  "actor": {
    "type": "user_actor",
    "email_address": "priya@example.com",
    "user_id": "user_01WxYzAbCdEfGhJkMnPqRsTu",
    "ip_address": "192.0.2.34",
    "user_agent": "Mozilla/5.0..."
  },
  "control": "directory_sync_enabled",
  "action": "attested",
  "status": "accepted_risk"
}
```

A person chose Accepted risk for a control that had no attestation. The full sample contains neither `previous_status` nor `review_date`, so there was no earlier value and no end date was set.

Whether this attestation still holds a month later is a separate question. An attestation is saved against a check result or a current value, and a `lapsed` activity reports that one of these has since come to differ. A settings change is not required, as a rewording of the value by Anthropic can have the same effect. Silence settles nothing, though. Manual controls' attestations get no `lapsed` activity at all, other ending changes do not always get one, and the feed in general does not capture every change. A month with no further activity for `directory_sync_enabled` is therefore no evidence that it stayed as it was.